**Monthly API credits in Claude plans**

Monthly API credits became part of three Claude plans on October 7, 2026: Max, Ultra, and Team. The credits recur each month and come included with the plan. Anthropic's announcement indicated that they are claimed, and it pointed subscribers to a guide titled "API credits for Max, Ultra, and Team plans" for the steps.